OpenTelemetry logging, which streams per-event telemetry from Cowork and Claude Code to a collector you run, can also capture prompts and responses. It is still not the recommended route to session content. Anthropic recommends the Compliance API for retrieving the content of Cowork and Claude Code sessions.